"Leaf" is the term for one entry in an organization's Access Transparency transparency log, the beta signed, append-only record read through Anthropic's Compliance API. A leaf is built by deterministically serializing the documented fields of an Access Transparency event. It is appended at the point when the event becomes eligible to appear on the Activity Feed. Only after that append does the feed serve the event.